**I searched our repo for "preserved thinking" and got no hits. What identifiers should I be grepping for?** *Inherited codebase, Claude API, several Claude models in use.*

Search for `prefix_mismatch_behavior` and `input_transformations`. Both names belong to the prefix check, in which the Claude API compares the `system` prompt, `tools` and messages that you send with what each `thinking` block's `signature` recorded. It applies on preserved-thinking models: today Claude Fable 5.2 and 5.1, Claude Mythos 5.2 and 5.1, Opus 5.5+, Sonnet 5.5+ and Claude Haiku 5.5.

Because you use several models, look each one up: Anthropic documents the check's result model by model on its Prefix checks page. Defaults differ by model and by surface, so choose `"error"` or `"drop_block"` explicitly, and log `input_transformations` or the 400s.